Someone who needs to learn how to access the API and make a request, then hold multi-turn conversations with Claude, can start with one group of lessons on Claude Academy. The same group goes on to system prompts, temperature, streaming, controlling model output and structured data. A quiz listed at 3 minutes comes right after the structured data lesson. These lessons form "Working with the API" in the course "Claude with Amazon Bedrock".